**Continuing only after Zoom SDK authentication succeeds**

To run follow-up code after authentication, and never after a failed attempt, the Zoom plugin's Windows Meeting SDK template passes a function pointer into the listener's constructor. Two conditions gate the call inside `onAuthenticationReturn(AuthResult ret)`: the result must equal `AUTHRET_SUCCESS`, and the pointer must not be null. A result other than success prints "[AUTH] Authentication failed: " followed by `ret`. In this `anthropics/knowledge-work-plugins` template, `AuthServiceEventListener` keeps the pointer in the private member `onAuthComplete`.

```cpp
    AuthServiceEventListener(void (*onComplete)());

private:
    void (*onAuthComplete)();
```